**Q: Our two-model Claude prototype outscores our old single-model config. Is that enough evidence to ship it?**

Beating one configuration is too low a bar. A multimodel pairing on the Claude Platform is worth building only if it beats the single model's whole curve of score against spend, meaning its results across effort levels. On your own workload, judge the pairing against two baselines: the same model at lower effort, and the next model down running alone.

An Anthropic result shows why the curve matters. On an internal agentic-coding benchmark, Claude Opus 5.5 at `high` effort, consulting Claude Fable 5.1 as an advisor, scored 1.7 points over Opus 5.5 alone at the same effort. That gain was at the edge of run-to-run noise, cost about 2.1 times as much, and landed about on Opus 5.5's own effort curve.